**Materials to gather before a connector submission**

An icon and two URLs, one for documentation and one for the privacy policy, are what every connector author should collect ahead of submitting to the Claude Connectors Directory. Carousel screenshots join that set only when the server is an MCP App, meaning it shows interactive UI. With these in hand, the author opens claude.ai/directory/manage, the developer portal.